Claude Fable 5.1 came out on September 1, 2026, and is now a legacy model on Claude Platform. Its status reads "Active (legacy)": developers can still send requests to it, using the ID `claude-fable-5-1` on the Claude API, but it is not the current Fable model. That role belongs to Claude Fable 5.2, and Anthropic suggests that users of Claude Fable 5.1 consider migrating. A migration guide describes what changes when moving from Claude Fable 5.1 to Claude Fable 5.2.